Saying "check my deployment logs" or "deploy my app to Vercel" in Claude Code is enough to set off a log check or a deployment, with no slash command needed. These natural-language requests work through the Vercel plugin from the Claude plugin marketplace, which also provides the explicit commands `/deploy`, `/vercel-logs` and `/vercel-setup`.